**Building your own record of customer-billed Claude API calls**

Your logs are the place to note which requests were charged to a customer, because the Claude API never reports the payer in a response. With Linked billing (beta, header `user-profiles-billing-2026-10-01`), some requests may be paid by you and others by a customer's Claude organization. Write a log entry at send time for every request in the second group. Those are the requests whose billing policy sets `bill_to` to `"user_profile"`:

```json
{
  "billing_policy": {"type": "billing_policy", "bill_to": "user_profile"}
}
```